**Two risky placements for user text on Claude Sonnet 5.5**

The `tool_result` block and a mid-conversation system message sent directly after a tool result are the two spots where Claude Sonnet 5.5 can mistake a user's mid-task message for injected text. Of the two, `tool_result` is misread most often, so user text never belongs inside it. When the misread happens, the model reports that the tool result contained text posing as a message from the user, and it either ignores the message or asks the user to confirm it.